"For my review" is a phrase that marks a Claude Cowork output as a draft you approve. In an offer workflow it appears in the instruction "Fill out the offer fields for my review." With that wording, nothing goes to the candidate or to signature until a person has checked the numbers.